Gareth wrote a shell script that resumes a Claude Code conversation and saves the reply as JSON. It exited with status 1 whenever that conversation was still working as a background session.

`claude --resume` can normally open a running background session, but Claude Code declines when the command line has any of these:

* Piped or redirected input or output
* Flags that configure the session, such as `--permission-mode`, `--model`, or `--settings`
* Flags that read the output, such as `--output-format json` or `--json-schema`
* Flags that limit or rewind the run, such as `--max-turns` or `--max-budget-usd`

It also declines when agent view is turned off. In each case Claude Code sends nothing, prints how to open or stop the running session, and exits with status 1. Gareth's script used `--output-format json` and redirected output. Adding `--fork-session` lets him resume a copy of the conversation instead.